An operations analyst maintains the team's dashboard, and one graph goes flat every time new code ships, even though the deploy queue is draining normally.

Anthropic's On-Call Kit explains this pattern in its deploy-rollout triage reference, a worked example whose content is fictional. When a monitoring chart flatlines after every deploy, the metric emits one series per pod, and a consumer reads the first series, it usually means the consumer is reading a dead pod's last minutes rather than the live system. The consumer here is whatever reads the metric, such as her chart.

The fix belongs in the query. She aggregates across series, using max or sum, so the result no longer depends on a single pod. The reference's rule is never to index into the series list.